# FAQ: reporting Claude Code session events with hooks

Hooks let Claude Code run a handler, such as a shell command or an HTTP endpoint, when an event fires and its `matcher` fits.

**Can I fire a hook only when the session moves to a particular model?**
Yes. `PreModelSwitch` and `PostModelSwitch` test the matcher against the canonical name of the model being switched to, which Claude Code derives from the `to_model` field. Examples are `claude-opus-5`, the list `claude-opus-4-6|claude-opus-5`, and the pattern `.*opus.*`.

**How do I catch cloud credentials that fail to load?**
Put `cloud_credential_error` in a `StopFailure` matcher. You need Claude Code v2.1.267 or later, or v2.1.317 or later when the credentials are for Azure. Other error types include `rate_limit`, `authentication_failed`, `oauth_org_not_allowed`, `account_on_hold`, `billing_error`, `invalid_request`, `model_not_found`, `server_error`, `max_output_tokens`, and `unknown`.

**Which values separate session lifecycle cases?**
`SessionStart` takes `startup`, `resume`, `clear`, `compact`, and `fork`. `SessionEnd` takes `clear`, `resume`, `logout`, `prompt_input_exit`, and `other`. `Setup` takes `init` and `maintenance`, for the CLI flag that triggered it. `PreCompact` and `PostCompact` take `manual` and `auto`, and `Interrupt` takes the sources `user`, `session`, and `system`.

**Why doesn't my HTTP handler run?**
Check `allowedHttpHookUrls`. Once it is defined, a handler whose URL doesn't match the merged allowlist is not run.

**Why is a variable not filled into my hook headers?**
When `httpHookAllowedEnvVars` is defined, Claude Code interpolates only the environment variables it lists. Both allowlists go in managed settings to cover organization-deployed hooks, or in any settings file for other hooks.